A `tool_use` content block is the part of a Claude API response that describes a tool call. It holds three things: the tool's name, a unique `id`, and the structured `input` for the tool. The block appears when Claude determines that a tool call is needed, and the same response carries `stop_reason: "tool_use"`. In the Python SDK, with `response` returned by `client.messages.create()` on a request that included a `tools` array, the fields are read like this:

```python
if response.stop_reason == "tool_use":
    for block in response.content:
        if block.type == "tool_use":
            print(block.name, block.id, block.input)
```